**Q: I'd like to pass a few options to our credential helper in Claude Desktop on 3P, including a client secret so I don't have to hardcode it. What's the setting?**

The setting is `inferenceCredentialHelperArgs` ("Helper script arguments", since version 2.110.0), but leave the secret out of it. In Claude Desktop on 3P (third-party mode), this string array holds one argument per entry, passed in order to the credential helper script that prints the inference credential. Unset, the script runs with no arguments. Secrets don't belong here, because the diagnostic report and other processes on the device can see the arguments. A bootstrap-delivered value needs user approval unless machine-scoped device management set the server's address (`trustBootstrapDelivery` overrides this default); MDM, local file and Enterprise Admin Console values need none.